**Refreshing tool definitions on an existing session**

*We changed a parameter on one of our wrapped MCP tools. There's a long-lived session I'd rather keep. Is the agent the only place I can re-declare?*

There is a second place. For MCP tools wrapped as custom tools in a Claude Managed Agents (beta) self-hosted sandbox, the changed tools can be declared on the agent, or on a session through an agent configuration update, provided that the session is idle.

The full update has two steps, in this order:

1. Declare the server's tools again, on the agent or on the idle session.
2. Restart the worker, the process in your sandbox that forwards calls to the MCP server.

Step 2 is needed whichever place you chose, because the worker reads the server's tool list only at startup.